While on call, Dana notices that one notification from Anthropic never reached the team's Modal app. She worries that the agent session behind it is now stuck in the queue for good. Her team runs the Modal demo from the anthropics/claude-quickstarts repository, where a `session.status_run_started` webhook starts Modal Sandboxes for managed-agent sessions.

The session is recoverable without special handling. In this demo the webhook is only a wake-up signal. When a delivery arrives, `modal_sandbox_webhook.py` drains everything queued in the self-hosted environment's work queue, using `client.beta.environments.work.poller(drain=True, auto_stop=False)`, rather than handling only the session named in that delivery. One successful delivery therefore recovers any that were missed, and the session Dana is worried about gets picked up when the next delivery drains the queue.